**Self-check: true or false on remote MCP servers for Claude Platform**

A remote MCP server makes services and tools available remotely over the MCP protocol, and developers attach one to Claude with the MCP connector API. Decide whether each statement holds before reading the answer.

**1. "A server shown as an example in the Claude Platform documentation has Anthropic's endorsement."**
False. Those examples are third-party services designed to work with the Claude API. Anthropic does not own, operate or endorse them.

**2. "You should read a server's terms and security practices before you connect it."**
True. Because the servers belong to other parties, users are advised to limit connections to servers they trust and to review each server's security practices and terms ahead of time.

**3. "A single set of connection instructions covers every remote MCP server."**
False. Each company that deploys a server provides instructions specific to that server. A developer therefore needs the server's own documentation, along with the necessary authentication credentials, before connecting it to Claude.

**4. "The documented examples are the only MCP servers that exist."**
False. The GitHub repository at https://github.com/modelcontextprotocol/servers points to hundreds more MCP servers.

**5. "Having trusted one company's server, you can skip the review for the next one."**
False. The review applies to each server individually, so a second server calls for its own look at security practices and terms, just as it calls for its own connection instructions.